Parallel test execution has to be switched off when updating inline snapshots in the Anthropic SDK for Python. The reason is that pytest-xdist is incompatible with `inline-snapshot`, which some tests in the anthropic-sdk-python repository use. Passing `-n0` turns parallel execution off, and passing `--inline-snapshot=fix` updates the snapshots after changes have been made, so the two appear together in one command:

```bash
./scripts/test --inline-snapshot=fix -n0
```